A workspace's telemetry export can start or stop after an apply if someone edited the destination's workspace list outside Terraform. The plan displays such an addition or removal, and the apply then reverts it. Teams that keep the list outside Terraform should tell Terraform to ignore it:

```terraform
resource "anthropic_beta_telemetry_destination" "example_beta_telemetry_destination" {
  endpoint_url = "https://gateway.example.com"
  workspaces   = { all = {} }

  lifecycle { ignore_changes = [workspaces] }
}
```

The URL is an example. This behavior concerns the `workspaces` argument of the Anthropic Terraform provider's `anthropic_beta_telemetry_destination` resource.